`VERIFICATION.md` is written by `/code-modernization:modernize-verify` in the Code Modernization plugin. For each built module it gives one of three verdicts, PROVEN, PARTLY PROVEN or NOT PROVEN, and it shows whether a person has signed it. The file's age matters as much as its presence: a built module counts as not proven yet if it has no `VERIFICATION.md`, or if that file is older than the module's code or tests.